An airline's crew-planning group gave Claude access to a roster tool last month and now adds a hotel-booking tool under a second hostname. The certificate that the group issued for the server names only the first hostname, and a third tool is already planned.

On an MCP tunnel in Claude Enterprise, each route has a hostname, and a server certificate that you issue has to cover the routes in its Subject Alternative Name. Two forms are allowed. The certificate can list a DNS name for each route's hostname, or it can carry this wildcard, which covers all routes:

```
*.<your-tunnel-domain>
```

With individual names, the group must list both the roster and hotel hostnames now, and the third route's hostname when it arrives. Reissuing once with the wildcard for its tunnel domain covers all three routes.